# Browser or terminal? Choosing a route for enabling services on Claude Models on Google Cloud (Anthropic managed)

Claude Models on Google Cloud (Anthropic managed) is the Claude API operated by Anthropic and reached through a Google Cloud project. It is one of two Google Cloud offerings for Claude, and Google Cloud handles its access and billing. Each calling project needs `claude.googleapis.com` and `anthropic-managed-claude.cloudpartnerservices.goog` enabled, and three routes lead to that result.

**The Claude page.** Pick this route when you are about to set up the Anthropic organization as well, since that step starts on the same page. After subscribing, you reach it at https://console.cloud.google.com/agent-platform/claude-platform by selecting your project and then **Anthropic managed**.

**APIs & Services.** This is the other browser route, and it enables the same two services.

**gcloud.** One command covers both services. Swap `my-project-id` for your project ID:

```bash
gcloud services enable claude.googleapis.com \
  anthropic-managed-claude.cloudpartnerservices.goog \
  --project=my-project-id
```

The account that runs the command matters. If gcloud can't find `anthropic-managed-claude.cloudpartnerservices.goog`, switch to the account that completed the Marketplace purchase and run it again, or contact your Anthropic account representative.

**After any of the three routes.** The next step is on the Claude page, where a button reflects the state of the Anthropic organization:

| Button label | What it tells you |
| --- | --- |
| **Activate** | Clicking it begins organization setup. |
| **Finish Setup** | The organization exists, and an administrator still has to complete the organization details form. |
| **Open Claude Console** | The organization is active. |